`org_user_trusted_devices_revoked` is the event that a Claude Enterprise (claude.ai) organization records whenever an Admin API request to sign a member out everywhere (an endpoint in beta) completes. No separate event name exists for the API route: the **Sign out everywhere** action on the Members page writes this same event. Owners can find it in the audit log export, which they download in claude.ai.